The Unity Video SDK skill is part of the partner-built Zoom plugin for Claude, kept in Anthropic's knowledge-work-plugins GitHub repository at `partner-built/zoom-plugin/skills/video-sdk/unity/unity.md`. It states three purposes. The first is integrating the Zoom Video SDK wrapper into Unity projects. The second is building custom in-scene video interaction experiences. The third is mapping session lifecycle and participant events into the Unity game loop and UI. The plugin as a whole helps with planning, building and debugging Zoom integrations, and this skill handles the Unity platform.